Improving a customer-facing AI sales agent without showing customers unreviewed edits is handled through a private test chat and a before/after card. The test chat is where changes are rehearsed, and the card is where each change to the agent's instructions gets the user's approval ahead of any customer seeing it. Both belong to the MyChatBot connector, which manages a MyChatBot agent from a Claude chat.